**Q: I'm brand new to Agent Skills and staring at an empty `SKILL.md`. Could someone show me how the file is supposed to be laid out?**

Start with frontmatter, a block of fields between two `---` lines, and write the instructions in Markdown after it. A minimal example for a dice-rolling skill:

````markdown
---
name: roll-dice
description: Roll dice using a random number generator. Use when asked to roll a die (d6, d20, etc.), roll dice, or generate a random dice roll.
---

To roll a die, use the following command that generates a random number from 1
to the given number of sides:

```bash
echo $((RANDOM % <sides> + 1))
```

Replace `<sides>` with the number of sides on the die.
````

The `name` must match the skill's folder name. The `description` tells the agent when to use the skill, and the Markdown body is what the agent follows after activating it.